The date on which a research interview was completed determines which Anthropic Privacy Center article describes how the responses are collected and used. A person who finished in December 2025 should read the article written for that month, while a person who finished after March 23, 2026 should read a different one. Both articles concern Anthropic Interviewer, the research survey tool that runs on the Claude Free, Pro and Max plans.